**What can still be wrong with a grader that passed its checks on day one?**

Two faults can turn up later: a rubric that is subtly wrong for one particular feature, and a canonical answer (the reference that outputs are graded against) that has gone stale. In hill-climbing a Claude-powered app, this is called mid-run grader drift. The up-front check proved the eval trustworthy at the start of the loop, which does not rule drift out.

Neither fault shows up as an implausible jump in score. What you see is one feature that stays flat whatever content you add. If a failure bucket resists three rounds of content that looks correct to you, re-read its rubric before writing a fourth.